**How to encode Amazon Bedrock refusal coverage as a lookup table in Python**

A classifier refusal is a Messages API response that Claude's safety classifiers declined. It arrives with HTTP status 200 and `stop_reason` set to `refusal`. If your tooling reports which deployments are listed for classifier refusals, give Amazon Bedrock and Amazon Bedrock (bedrock-runtime) separate entries, because their model lists differ.

1. Record the eight models for Amazon Bedrock and the eleven for Amazon Bedrock (bedrock-runtime). The status is Available through the Messages API on both. The strings below are display names for a report, not API model IDs.

```python
BEDROCK = {
    "Claude Fable 5.1", "Claude Mythos 5.1", "Claude Fable 5",
    "Claude Mythos 5", "Claude Opus 5.5", "Claude Opus 5",
    "Claude Sonnet 5.5", "Claude Haiku 5.5",
}
BEDROCK_RUNTIME = {
    "Claude Fable 5.2", "Claude Mythos 5.2", "Claude Fable 5.1",
    "Claude Mythos 5.1", "Claude Fable 5", "Claude Opus 5.6",
    "Claude Opus 5.5", "Claude Opus 5", "Claude Sonnet 5.6",
    "Claude Sonnet 5.5", "Claude Haiku 5.5",
}
```

2. Subtract the sets to confirm that you typed them correctly. `BEDROCK_RUNTIME - BEDROCK` should hold Claude Fable 5.2, Claude Mythos 5.2, Claude Opus 5.6 and Claude Sonnet 5.6. `BEDROCK - BEDROCK_RUNTIME` should hold Claude Mythos 5 alone, so neither set contains the other.

3. Mark the entries that stay valid beyond Bedrock. Four models are listed for Messages API classifier refusals on every platform: Claude Opus 5.5, Claude Opus 5, Claude Sonnet 5.5 and Claude Haiku 5.5. Besides the two Bedrock platforms, that covers Claude Platform on AWS, Claude Models on Google Cloud (Anthropic managed and Google managed) and Microsoft Foundry (hosted on Anthropic and hosted on Azure).